**Can a custom Claude skill hold several files and heavy calculations?**

Yes. A custom skill, meaning a package of specialized knowledge that you build and upload for Claude to use, can be a multi-file bundle that performs complex computation. Developers who want a worked case of this, centered on valuing companies and analyzing risk, can study the last of three examples in the Claude Cookbook notebook "Building custom Skills for Claude" (October 15, 2025). The notebook calls it the most advanced skill it builds, and its name is the Financial Modeling Suite.